**Mentioning Claude in one of our older Slack channels gets either a notice or total silence. What broke, and how do we fix it?**

Check whether the channel is still set to **Legacy (disabled)**. The earlier Claude in Slack is retired, and a mention in a channel with that setting gets a notice or no reply. An admin can move the channel to Claude Tag, the second generation of the Claude app in Slack:

1. Go to **Claude's access > Channels** at `https://claude.ai/admin-settings/claude-tag?access=channels`.
2. Open the channel's page.
3. On its **Advanced** tab, set **Claude Tag version** to **New**.

That setting takes the channel off Legacy.